Grant applications take a while to draft, and a writing assistant for nonprofits shows a blank panel until Claude finishes filling a `save_section` tool. The assistant's production build uses Claude Platform on AWS, and a partner edition runs on Microsoft Foundry. The product owner wants the same gradual reveal in both editions.

Fine-grained tool streaming provides it by sending the tool's input to the client during generation, with no buffering or validation step on the server. Claude Platform on AWS offers it through the Messages API, and so does Microsoft Foundry, each with status Available for all models.

Both editions set `eager_input_streaming` to `true` on `save_section` and stream the request. When the accumulated input fails to parse, the tool cannot run. The app can then return a `tool_result` with `is_error` set to `true`, whose content wraps the raw string under an `INVALID_JSON` key.